**Q: How do I make sure that code pushed by PR Steward gets reviewed, with GitHub doing the enforcing?**

Two settings work together for PR Steward, the agent that works on open pull requests as the Claude GitHub App. First, require reviews with GitHub's branch rules. Second, make sure the app can't bypass them. If you use rulesets, keep the Claude GitHub App off each ruleset's bypass list. If you use a classic branch protection rule, keep the app off the **Allow specified actors to bypass required pull requests** list. This matters because, in an Anthropic-hosted environment, Anthropic's service allows requests such as merging and pushing to other branches, and leaves them to the branch rules you set.